**An Admin API key without the needed scope**

Project tags requests to the Claude Admin API depend on the scope of the Admin API key that sends them. If the key doesn't have the scope that a given call requires, the call is refused, and the response offers no `error_code` to explain why. For this beta feature, a missing scope shows up as a plain `403` error.